Because the event stream of a Claude Managed Agents session is open-ended, PHP's default HTTP client, a buffered PSR-18 one, never returns from it. Ordinary requests such as sending events work with that default and should stay on it. The streaming call alone gets a different transport: a Guzzle client constructed with the `stream` option set to true and handed to the beta method `streamStream()` through `requestOptions: ['transporter' => $streamingClient]`.

```php
$streamingClient = new GuzzleHttp\Client(['stream' => true]);

// streaming transporter
$stream = $client->beta->sessions->events->streamStream(
    $session->id,
    requestOptions: ['transporter' => $streamingClient],
);
// default client
$client->beta->sessions->events->send(
    $session->id,
    events: [['type' => 'user.message', 'content' => [['type' => 'text', 'text' => 'Summarize the repo README']]]],
);
```